**What shape does `input_schema` take for a Claude API tool?**

I've used JSON Schema for years, but I'm not sure how to lay out the arguments of a tool. Say I have a `get_weather` tool that needs a location.

**Answer:** The `input_schema` part of a Claude API tool specification is an object schema. It has `"type": "object"`, a `properties` map with one entry per argument, and a `required` list that holds argument names. For `get_weather`, `location` is a required string property:

```python
"input_schema": {
    "type": "object",
    "properties": {
        "location": {
            "type": "string",
            "description": "The location to get the weather for."
        }
    },
    "required": ["location"]
}
```

The name `location` appears twice: once as a key in `properties`, which describes it, and once in `required`, which marks it as mandatory.